# Worked Example: Following a Zoom Event to Its Handler

This example traces how a meeting event reaches application code in `ZoomWebSocketClient`, the sample class in the WebSocket connection reference of the partner-built Zoom plugin in Anthropic's knowledge-work-plugins GitHub repository.

**Registration.** The client keeps a `Map` called `handlers`. Its `on` method stores a function under an event name:

```javascript
on(event, handler) {
  this.handlers.set(event, handler);
}
```

The reference's usage example fills the map with three entries and then calls `client.connect()`:

| Event name | Field the handler reads |
|---|---|
| `meeting.started` | `payload.object.topic` |
| `meeting.ended` | `payload.object.uuid` |
| `meeting.participant_joined` | `payload.object.participant.user_name` |

**Connection.** The `connect()` method waits for an access token and then builds the socket URL from the subscription ID and that token:

```javascript
await this.getAccessToken();

const url = `wss://ws.zoom.us/ws?subscriptionId=${this.config.subscriptionId}&access_token=${this.accessToken}`;

this.ws = new WebSocket(url);
```

Once the `open` event fires, `reconnectAttempts` returns to 0, the ping interval begins and the token refresh is scheduled.

**Dispatch.** Each incoming message passes through this handler:

```javascript
this.ws.on('message', (data) => {
  const event = JSON.parse(data);
  const handler = this.handlers.get(event.event);
  if (handler) {
    handler(event.payload);
  }
});
```

Suppose someone joins a meeting and the message's `event` field is `meeting.participant_joined`. The client parses the JSON, looks up that name in the map and finds the registered function. The function receives `event.payload` alone, not the whole message, so it reads the name as `payload.object.participant.user_name` and logs it after the text `Participant joined:`.

Now suppose a message arrives whose `event` name was never passed to `client.on`. The lookup finds nothing, the `if (handler)` check fails, and the client ignores the message.